How many rows come back if a request doesn't say, and what is the most that can be asked for at once? A QA tester writing boundary cases for a list screen needs those numbers. For Canopy, the project management app described in `prompts/canopy/BUILD_PLAN.md` of Anthropic's archived `riv2025-long-horizon-coding-agent-demo` repository, they come from `PaginationSchema`, a Zod validation schema in `common.ts`:

```typescript
export const PaginationSchema = z.object({
  page: z.number().int().min(1).default(1),
  limit: z.number().int().min(1).max(100).default(50),
  sortBy: z.string().optional(),
  sortOrder: z.enum(['asc', 'desc']).default('desc'),
});
```

With no values supplied, `page` is 1, `limit` is 50 and `sortOrder` is `'desc'`. The tester's edge cases follow from the bounds: a `page` of 0 or a `limit` of 101 falls outside the schema, as does a fractional number. `sortBy` is an optional string with no default.